An IT architect at a hospital network has dozens of applications that cannot share information, and every quote for linking two of them comes back too costly. She wonders whether another organization found a way around this.

TELUS, the Canadian communications technology company, described the same problem in Anthropic's customer story. It operates hundreds of specialized, vastly different technology systems, and that fragmentation initially created barriers to innovation and collaboration. Justin Watts, Distinguished Engineer at TELUS, compared it to "a symphony where each musician speaks a different language." Before generative AI, he said, connecting the systems required complex custom integrations that were prohibitively expensive and time-consuming. In his account, AI now serves as a "universal translator" between systems, understanding their different languages and creating connections that weren't possible before, which he said eliminated silos between teams.